**Q: I uploaded a file early in a long Claude Code session. I thought files like that got attached again automatically after the conversation was compacted. Is that still true?**

No, that behavior ended with Claude Code 2.1.333 (November 30, 2026). The release changed compaction, the step that `/compact` runs on a conversation, so that three kinds of content are no longer re-attached afterwards: uploaded files, downloads and saved tool results.

Claude has not lost access to them. It can read any of them again when it needs them. If you want Claude to work from your uploaded file after a compaction, you can ask it to read that file again instead of assuming it was re-attached.